A data analyst named Tomás has joined a team with an unfamiliar CockroachDB database. Before writing a report he needs to see what schemas exist, which tables are in them, and what a few test queries return, and he would rather not switch windows to find out.

The CockroachDB plugin for Claude Code provides three core MCP tools that match those needs. MCP tools are the actions the plugin makes available to Claude Code. The three are execute SQL, list schemas and list tables. According to the plugin's marketplace listing, they let a user explore database structure, run queries and manage data without leaving the coding session. Tomás could begin with one of the listing's suggested prompts: "List all tables in my database and describe their schemas".